**Questions and answers: which list method to call in the beta organization API (Anthropic TypeScript SDK)**

All methods here are beta and are reached through `client.beta.organization` in the Anthropic TypeScript SDK. RBAC stands for role-based access control, and `{ ...params }` is the request's parameters object.

**Which RBAC roles go with a given connector?**
Start from the connector. The call `client.beta.organization.connectors.rbacRoles.list(connectorID, { ...params })` sends GET /v1/organizations/connectors/{connector_id}/rbac_roles, and the answer is typed `BetaConnectorRBACRolesPageCursor`.

**What permissions does a role have?**
Give the role's ID to `client.beta.organization.rbacRoles.permissions.list(rbacRoleID, { ...params })`. This `rbacRoles` hangs directly from `organization`, not from `connectors`. The endpoint is GET /v1/organizations/rbac_roles/{rbac_role_id}/permissions, and the return type is `BetaRBACRolePermissionsPageCursor`.

**Who belongs to an RBAC group?**
The members come from `client.beta.organization.rbacGroups.members.list(rbacGroupID, { ...params })`, a GET on /v1/organizations/rbac_groups/{rbac_group_id}/members that returns `BetaRBACGroupMembersPageCursor`.

**How does someone missing from that list get into the group?**
Call `client.beta.organization.rbacGroups.members.add(rbacGroupID, { ...params })`. It uses POST on the path that the member list reads from, and it returns a `BetaRBACGroupMember`.

**Where are the organization's Academy enrollments?**
They are listed by `client.beta.organization.academy.enrollments.list({ ...params })`, which maps to GET /v1/organizations/academy/enrollments and returns `BetaAcademyEnrollmentsPageCursor`. Unlike the three list methods above, it has no ID as a positional argument.